**An auto-resumed call errored out partway through a long turn. I'll just grab the last token from the error and continue, yes?**

There's no token to grab. When the Claude SDK resumes a Resumable Messages (beta) turn automatically, it sends resuming requests on your behalf. If one of those requests fails, the call returns that request's error and doesn't include a resumption token.

Without a token you can't continue from the point where the turn paused, so the recovery is to start the turn again. Build your error handler around that: hold on to the inputs of the original request so you can resend them when an automatically resumed call fails.